**`description`, `display_name` and `manifest_version` on a Plugin**

In the Plugins API's Plugin object, `description`, `display_name` and `manifest_version` all describe the served version, meaning the version claude.ai serves to members. Each of the three is a string or null. `manifest_version` holds the `version` from the served version's manifest, normalized for display. Only Claude Enterprise organizations have the Plugins API; it is not offered to Claude Console organizations or organizations with HIPAA readiness enabled.

```json
"description": "Reviews pull requests against your team's conventions.",
"display_name": "Code Review Helper",
"manifest_version": "1.2.0"
```